On the Claude API and Claude Models on Google Cloud (Anthropic managed), async tools in Claude Managed Agents (beta) support 14 models from five families. The feature lets an agent keep working while its tool calls run.

- Claude Fable: 5.2, 5.1, 5
- Claude Mythos: 5.2, 5.1, 5
- Claude Opus: 5.6, 5.5, 5, 4.8
- Claude Sonnet: 5.6, 5.5, 5
- Claude Haiku: 5.5

Opus contributes the most models, four, and Haiku contributes one.